Which framework should put a print shop's Claude support chatbot on the network? The shop's developer has Python code that handles questions about paper weights and file formats, but only someone running it locally can get an answer, and the storefront site has no address to send messages to.

The missing piece is an API wrapper, a simple layer developed around the chatbot's function that turns the code into an HTTP service. Flask and FastAPI are two examples of frameworks that can do the wrapping; they are offered as examples, and neither is a requirement. The resulting service could accept the user input and return the Assistant response in its entirety. A real-time support chatbot built on Claude requires an API service of this kind, followed by a web interface for customers.